**Product comparisons come back as paragraphs**

*Users ask our Claude Fable 5.1 chat assistant to compare four plans and get unbroken prose. Same system prompt as always. What changed?*

Read that system prompt for anti-formatting language. Earlier Claude models overused bullets and bold in chat, so many prompts picked up rules to suppress them. Claude Fable 5.1 leans the other way: it uses bold less and is less likely to reach for headers, lists, or quotation marks.

Either delete the old rule or replace it with one that states when specific formatting fits. For a multi-plan comparison, this line from Anthropic's sample rule applies:

```text
Use lists and bullet points when asked to, or when the content is multifaceted enough that they help with clarity.
```